**Is there a way to look for Splice samples from inside Claude?**

Yes. Splice is listed on the Claude marketplace, and the listing has an "Add to Claude" link for adding it. The listing's tagline sums up its purpose as "Search Splice's sounds catalog, build stacks & more!" Once Splice is added, the two headline activities are searching the catalog of sounds and building stacks, which are sets of complementary sounds. The listing calls the integration the Splice MCP Server and describes it as a set of discovery and ideation tools for music creators, backed by Splice's catalog of royalty-free samples.